# Running commands and editing files: server side or client side

A coding assistant built on the Claude API has to run commands and change files somewhere. Anthropic-provided tools offer two locations. Server tools execute on Anthropic's infrastructure. Client tools have a schema written by Anthropic, and your application performs the work. A request may include both kinds in its `tools` array, next to tools you define yourself.

## On Anthropic's infrastructure

The code execution tool is a server tool, and its abilities depend on the version in `type`. The legacy `code_execution_20250522` handles Python and nothing else. Bash and file operations come with `code_execution_20250825`. For programmatic tool calling from within the sandbox, there is `code_execution_20260120`. With `code_execution_20260521`, the tool description states the per-cell time limit.

## In your application

The bash tool (`bash_20250124`) and the text editor tool are client tools. The text editor's version is chosen on a different basis from code execution's: it follows the model you target, not a feature.

| Target model | Text editor `type` |
| --- | --- |
| Claude 4 and later | `text_editor_20250728` |
| Earlier models | `text_editor_20250124` |

## Two examples

An assistant that edits a repository on a developer's laptop with a Claude 4 or later model would declare `text_editor_20250728`, and the application would apply each edit. An assistant that needs shell commands and scratch files without hosting an execution environment would declare code execution instead, avoiding `code_execution_20250522` because it is limited to Python.